**Quick check before we pick a provider: is the direct Claude API the only place to get per-agent threads in Claude Managed Agents?**

It isn't. Session threads, where each agent of a multiagent session does its work, are offered on four platforms:

- Claude API
- Amazon Bedrock
- Claude Platform on AWS
- Claude Models on Google Cloud (Anthropic managed)

The status is beta on each of the four, so none of them gives you a generally available version. Session threads are also in beta on every model, and the required beta header is `managed-agents-2026-04-01`.